`strictKnownMarketplaces`, Claude Code's managed allowlist of plugin marketplace sources, is enforced before network and filesystem operations. `extraKnownMarketplaces`, the key that registers missing marketplaces, has timing that depends on where it is written. From user settings or managed settings, Claude Code applies it immediately. From a repository's settings files, Claude Code applies it only after the workspace trust dialog.